**Q: New to this. I want to build a RAG pipeline with LlamaIndex. Which Claude Cookbooks notebook covers that?**

Open `Basic_RAG_With_LlamaIndex.ipynb`. It is the first notebook listed in the `third_party/LlamaIndex` folder of the Claude Cookbooks repository (anthropics/claude-cookbooks), and its purpose is to help developers build RAG pipelines with LlamaIndex. RAG stands for retrieval-augmented generation, and LlamaIndex is a data framework for LLM-based applications that benefit from context augmentation. The examples in the Claude Cookbooks call for a Claude API key. The same folder also has `Multi_Document_Agents.ipynb`, a separate notebook for building an efficient RAG pipeline over a large number of documents.